**Q: My thinking blocks from Claude Sonnet 5.5 come back with empty text. How do I get something readable?**

Set `display` to `"summarized"`. On Claude Sonnet 5.5 it defaults to `"omitted"`, which returns thinking blocks with empty text. With `thinking={"type": "adaptive", "display": "summarized"}`, each thinking block holds a readable summary of the reasoning in `block.thinking`, along with a `signature`. In the Anthropic Python SDK:

```python
for block in response.content:
    if block.type == "thinking":
        print(block.thinking)
        print(bool(getattr(block, "signature", None)))
```

In a Claude Cookbook run with tools, both the thinking block before the tool calls and the one after the tool results had a signature. The signature covers the full, unsummarized reasoning. Pass thinking blocks back unchanged on follow-up requests, because a block whose signature doesn't verify is rejected with a 400.